# Decision guide: uploading and referencing files with the Claude Files API in Ruby

Sending a file to Claude through the Files API with the Anthropic Ruby SDK involves two choices: how to hand the data to `client.files.upload`, and which content block should refer to the result.

## Where is the data now?

**On disk.** Wrap the location in `Pathname(...)`, for example `Pathname("report.pdf")`, after `require "pathname"`. A bare string will not work as a path: the Ruby SDK uploads any plain `String` as the body of the file.

**In memory.** Build the `file:` argument from the content itself and name it explicitly.

```ruby
file = client.files.upload(
  file: Anthropic::FilePart.new(content, filename: "notes.txt", content_type: "text/plain")
)
```

Here `content` is the data that the program already holds, so no temporary file has to be written first.

## What kind of file is it?

A content block is one element of a message's `content` array. Both kinds of block below use an identical `source`, with `type: "file"` and the `file_id` that the upload returned. Only the outer `type` changes.

| Uploaded file | Outer `type` |
|---|---|
| A document such as a PDF | `"document"` |
| An image | `"image"` |

For a PDF:

```ruby
{ type: "document", source: { type: "file", file_id: file.id } }
```

For an image:

```ruby
{ type: "image", source: { type: "file", file_id: file.id } }
```

Either block goes into the `content` of a user message passed to `client.messages.create`.